The finance lead of a translation agency is drafting next year's budget and needs to know when Anthropic will charge the company and how to predict the amount. The agency has 12 seats, all of the same type, on a Claude Team plan purchased directly on the web.

The document to plan around is the subscription invoice. Anthropic issues it at the start of each billing cycle, every month or once a year depending on the billing interval, for the seats on the plan at that time. A renewal charges the full price for each seat:

- Monthly plan: monthly seat price × number of seats
- Annual plan: monthly seat price × 12 × number of seats

On annual billing, the agency's seat charge is therefore the monthly seat price × 12 × 12 seats, invoiced once at the start of the cycle. Tax is calculated from the billing address.